# Tamper-evident records: the Access Transparency transparency log

A transparency log is a technique for making a record tamper-evident. Entries are only ever added at the end. Whenever the log gains entries, its operator signs a short statement called a checkpoint, which commits to everything recorded so far through a Merkle tree hash. Someone who saves a checkpoint can later demand proof that the log still holds all the entries it covered, unchanged and in the same order. Deleting or rewriting a covered entry is therefore visible to that person. Certificate Transparency and the Go module checksum database both rest on this idea.

On Claude Platform, Anthropic applies the technique to Access Transparency, a feature available to eligible customers. Once Access Transparency is enabled, Anthropic maintains a transparency log for the organization. The log is in beta, so its endpoints and response shapes can change. It is an append-only, cryptographically signed record of two event types, `anthropic_access` and `cmek_preserve`, and it receives each such event recorded for the organization after the log was created. With signed checkpoints and Merkle proofs from the Compliance API, the organization can confirm cryptographically that no event was removed or altered after being committed.

A checkpoint in this log is a brief text document with three statements:

- the log's origin, the string that identifies it
- its current size
- the root hash that commits to every leaf, meaning every entry

Anthropic publishes a new checkpoint each time the log grows, and one or more of the log's signing keys sign it.

The serving format is C2SP tlog-tiles, an open specification that presents a log as signed checkpoints plus static, cacheable tiles of hashes and entries. Clients can fetch the hashes and compute every proof on their own, and tooling written for the standard can parse this log's checkpoints, tiles, and proofs.